**`allowedProviders` with an Enterprise Admin Console connection**

`allowedProviders`, when a computer's Claude Code managed settings use it, needs to include the provider from the Enterprise Admin Console's **Connection** page. For a gateway, add `customEndpoint` to the list and set `ANTHROPIC_BASE_URL` in the managed `env` to your **Gateway base URL**, written with a lower-case host and no trailing slash. A cloud provider whose base URL isn't the provider's own service address also needs `customEndpoint`, plus that exact address in the managed `env`, for example as `ANTHROPIC_BEDROCK_BASE_URL`.